**Four non-obvious steps to read about first**

Seeding the schema into the memory store, sending one message that states the goal and names the agents, checking what ran, and attaching the analyst read-only are steps that a newcomer may not expect. Because of them, skill.md in the knowledge-wiki quickstart (anthropics/claude-quickstarts) directs Claude to suggest reading "How it works" in `README.md` ahead of any notebook cell. With that reading done, the user works through the notebook started by `jupyter lab distill_documents_into_knowledge_wiki.ipynb`.